**Some clients ask my MCP server for a draft protocol version. I know the version exists, I just chose not to implement it. Is there a proper way to refuse?**

Yes: return `UnsupportedProtocolVersionError`. In version 2026-07-28 of the Model Context Protocol (MCP) specification, its JSON-RPC code is -32022, defined by the constant `UNSUPPORTED_PROTOCOL_VERSION`. The error applies when the request's protocol version is unknown to the server, and equally when the version is unsupported, such as a known experimental or draft version that the server has decided not to implement. Your case is that second one. If the server answers over HTTP, the response status code MUST be `400 Bad Request`.